Category labels that your team coins for itself have no place in an answer to Anthropic under Enterprise Frontier Safeguards (beta). A response file, which reports your findings on a Safety Case, is valid only when all of its categories are values a Safety Case can hold, `cyber` and `other` being examples. Begin with the categories already listed on the case under review. If the violation you confirmed matches none of them, send this:

```json
"determination": "violation",
"policy_categories": ["other"]
```

The response field that follows these rules is `policy_categories`.